Wonda, Wondr Health's Claude-powered AI coach, was evaluated in three ways before any real participant met it. Internal Wondr employees adopted personas and put 700+ questions through the system, covering onboarding workflows, human escalations, and specific questions about Wondr content. Automated evaluators ran alongside that testing, with Claude Haiku acting as an LLM judge, meaning a language model that assesses the responses. There were also two rounds of scored human evaluation.